Skills from the S&P Global Plugin can be installed individually in Claude Desktop, without the full plugin. The user opens Settings, navigates to Capabilities → Skills, clicks Add and uploads one or several skill files from the repository. Uploaded skills are available immediately in Claude Desktop sessions. For installing individual skills in Claude Code, the plugin's README refers users to the Claude Code documentation.